**Reaching underrepresented job-seekers through partnerships**

First-generation college students and other historically underrepresented talent often go unrecognized by traditional hiring practices. Partnerships with CUNY, America Needs You and American Student Assistance aim to open doors for them, while work with employers including Ernst & Young and Athena is directed at changing how those employers hire. Both sets of relationships belong to Skillfully, the Claude-powered job simulation company described in an Anthropic case study.